The maintenance logs at Ingrid's brewery are shorthand: part codes, fragments, lines with no periods. Her nephew wired them into a question-answering tool on the Claude API with references turned on, sending the logs as raw text, and the quoted passages start and stop in odd places.

Document type is the thing to change. In the Claude API citations feature, which links an answer to the supplied text behind it, a plain text document gets chunked into sentences automatically. When material doesn't work well with sentence chunking, a custom content document is the better choice, because the developer defines the chunks. He can send each log entry as one chunk. In the Anthropic Python SDK, with `entry` holding a log entry:

```python
document = {
    "type": "document",
    "source": {"type": "content", "content": [{"type": "text", "text": entry}]},
    "title": "Boiler log, entry 14",
    "citations": {"enabled": True},
}
```